The kiosk software at a ferry terminal declares an old `rust-version` in its manifest. An engineer adding Claude-generated delay announcements runs `cargo add anthropic`, sees it succeed, and then finds that the installed version is 0.0.x and the official examples don't match it.

Anthropic's official Rust SDK (in beta, starting at `anthropic` 0.1.0) requires Rust 1.94.1 or later, plus a C compiler. When either the toolchain or the project's `rust-version` is too old, `cargo add` selects a 0.0.x release, which is a community crate with another interface.

The repair has an order to it. Remove the wrong crate, update whichever of the two is behind, and only then add the crate back:

```bash
cargo remove anthropic
# update the toolchain or rust-version to 1.94.1 or later
cargo add anthropic
```

The machine that builds the kiosk also needs that C compiler.